**Decision guide: does Zapier for Real Estate fit your practice?**

Zapier for Real Estate appears among the plugins in the Claude marketplace on claude.com. Four questions, each answered from its listing, help decide whether it matches a given real estate business.

**1. Who will use it?** The plugin is meant for agents, teams and brokerages. An individual agent falls within its stated audience, and so does a group of agents or a whole brokerage.

**2. Where are your leads and deals kept?** Follow Up Boss, kvCORE and Lofty are the three products in which the listing says the plugin works real estate leads and deals. If your business uses one of them, it matches the first group of products that the listing names.

**3. Do you rely on another real estate product?** A second group of seven is named as working with the plugin through Zapier:

- Brivity
- Sierra Interactive
- Wise Agent
- BoomTown
- Real Geeks
- Homebot
- Fello

Check your own tools against both groups, since the listing presents them in separate sentences: the three products for leads and deals first, and then the seven that work through Zapier.

**4. Is the job a one-off or something to automate?** The plugin supports both. Its tasks can be run once from a chat, or they can be set up as an automation. An agent with a single request can make it in a chat, and a team that wants the same task handled without asking each time can choose the automation.